**Q: I'm setting a vault credential secret with the Anthropic Terraform provider. Since the argument ends in `_wo`, the secret can't land in any Terraform file, so a normal variable is fine, right?**

No, a normal variable leaves a gap. Arguments that end in `_wo`, such as vault credential secrets, are write-only and are never stored in state. A saved plan is a different matter: it still contains any secret that is written in your configuration or passed through an ordinary variable.

Pass secrets through variables declared with `ephemeral = true` instead. Setting write-only secrets with the Anthropic Terraform provider also requires Terraform 1.11 or later, while the provider's general minimum is Terraform 1.0.